**Q: I've run risk workshops for years, so I'm checking my reading. In the matrix of the risk-assessment skill in Anthropic's Operations plugin, an unlikely but high-impact risk only comes out as Medium, correct?**

Correct: low likelihood with high impact is rated Medium. The skill's matrix crosses likelihood with impact to give a risk level, and the full set of ratings is:

- **High likelihood:** Medium at low impact, High at medium impact, Critical at high impact.
- **Medium likelihood:** Low at low impact, Medium at medium impact, High at high impact.
- **Low likelihood:** Low at low impact, Low at medium impact, Medium at high impact.

Medium is thus the highest level that a low-likelihood risk can reach, and also the lowest level that a high-likelihood risk can receive.